# Worked example: reading `items.limits`

In the Anthropic Terraform provider, the `anthropic_workspace_rate_limits` data source returns a workspace's rate-limit entries, and each entry has a `limits` list. An element of that list has four read-only attributes: `type`, `value`, `org_limit` and `source`. `type` is a String naming the limiter type, such as `requests_per_minute` or `input_tokens_per_minute_cache_aware`.

Suppose the data source is read with its optional `include_inherited` argument set to `true`. The numbers below are invented for illustration and are not real limits.

| Row | `type` | `value` | `org_limit` | `source` |
|---|---|---|---|---|
| A | `requests_per_minute` | 100 | 400 | `workspace` |
| B | `input_tokens_per_minute_cache_aware` | 90000 | 90000 | `organization` |

**Row A.** The source is `workspace`, so a workspace-level override is stored. When `source.type` is `workspace`, `value` reports that override, here 100. The 400 in `org_limit` is the organization-level value for the same limiter type and is given for reference.

**Row B.** The source is `organization`, which means no override is stored and the organization's value applies. `value` then reports the organization's number, and for such rows `value` equals `org_limit`. This row appears only because `include_inherited` is `true`; values sourced from the organization are not listed otherwise.

**A variation on row A.** If the organization had no limit configured for `requests_per_minute`, `org_limit` would be `null`, while `value` would still show the workspace's override. Any expression that compares the two numbers has to allow for that `null`.